**Troubleshooting: an older Anthropic TypeScript SDK lacks a tool, block type or beta**

**Symptom.** A project on a mid-2025 release of anthropic-sdk-typescript cannot find SDK support for an identifier or a content type.

**First check.** Compare the installed version with the release that added the feature.

| Missing feature | Added in | Date |
|---|---|---|
| Web search | 0.50.0 | 2025-05-09 |
| Claude 4 models, Files API, code execution tool, MCP (Model Context Protocol) connector | 0.52.0 | 2025-05-22 |
| `text_editor_20250429` | 0.53.0 | 2025-06-04 |
| `fine-grained-tool-streaming-2025-05-14` | 0.54.0 | 2025-06-11 |
| Search Result Content Blocks | 0.56.0 | 2025-07-03 |
| `text_editor_20250728`, `claude-opus-4-1-20250805` | 0.58.0 | 2025-08-05 |
| `context-1m-2025-08-07` beta | 0.60.0 | 2025-08-13 |
| `code-execution-2025-08-26` tool | 0.61.0 | 2025-09-02 |
| `web_fetch_20250910`, documents in tool results | 0.62.0 | 2025-09-10 |

**A common misreading.** The date inside an identifier is not the date of SDK support. `fine-grained-tool-streaming-2025-05-14` carries a May date, but the SDK added it on 2025-06-11. Likewise, `text_editor_20250429` names April and arrived in June 2025.

**Two code execution entries.** Version 0.52.0 added the code execution tool, while the specific `code-execution-2025-08-26` tool needed 0.61.0.

**Search results versus documents.** These are separate additions. A project on 0.56.0 has Search Result Content Blocks but must reach 0.62.0 for documents in tool results.

**If something disappeared after an upgrade.** Version 0.58.0 removed older deprecated models, so a project that crossed that release should review the model names in its code.